Before running a script that changes how a company plugin collection is installed, Tomás, an IT engineer at an architecture practice, has to ask his security lead for a key. She wants to know exactly which kind of key he needs and with what permission.

The script calls Update Plugin Marketplace in the Claude API, `POST /v1/organizations/plugin_marketplaces/{marketplace_id}`, which sets a marketplace's default installation setting. The credential this endpoint accepts is an Admin API key carrying the `write:plugins` scope, so that is what Tomás requests. His script passes the key as a bearer token:

```bash
-H "Authorization: Bearer $ANTHROPIC_API_KEY"
```

The key is one condition, and the organization type is another. The Plugins API works for Claude Enterprise organizations only, which leaves out Claude Platform (Claude Console) organizations and any organization with HIPAA readiness enabled.